# Questions from New Claude Code Users

**A teammate uses an API key and I use an Enterprise seat. Do we have different products?**

No. The sign-in method, whether a Claude Enterprise seat or an API key, decides how Claude Code meters usage. Everything else about Claude Code behaves the same way for both of you.

**Why did my session start on a different model than hers?**

The default model in Claude Code depends on two things: how you signed in and your organization's settings. Two people can therefore begin on different models. Running `/model` shows which one you are using and lets you switch.

**What is the indicator that fills up as I work?**

It tracks the context window, which is the most text the model can consider at one time. Claude Code updates the indicator live so that you can see how much room is left.

**What happens when the context window is full?**

Claude loses a clear view of the oldest parts of the conversation, and the quality of its answers drops.

**I am halfway through a long task and the indicator is high. What should I do?**

Run this command:

```
/compact
```

It replaces the conversation so far with a short recap. Space is freed, the essential context is preserved, and you can continue the same task. This mid-task situation is what `/compact` is meant for.

**Will the session stop if I forget to run it?**

Rarely. Claude Code auto-compacts when you get close to the context limit, so you will seldom hit a hard wall.